**How Claude Tag behaves when a channel has no stored reply mode**

Claude reads a Slack channel and replies when it can help, the `automatic` mode, if nothing else has determined how it participates. That requires that the channel stores no mode, nobody picked one in Slack, and nobody attached the channel to an on-call setup before Claude was first used. The beta Claude Tag API for Claude Enterprise organizations doesn't fill in `automatic` for an unstored mode. It shows `null` for `reply_mode`, and a read of applied values reports the source type `default`.